**Plan review: a proposal to automate ticket routing with Claude**

The proposal under review reads: "Install the Anthropic SDK, create three categories (Problem, Question, Other), and have Claude classify each support ticket by what the customer wants." The reviewer left four comments.

**1. The setup list is incomplete.** Installing the Anthropic SDK covers one of four prerequisites. The project also needs a Claude API credential, for example Workload Identity Federation for a service or CLI sign-in on a developer's own machine. It needs access to the existing support ticketing system, along with familiarity with it, and a sample set of historical tickets for testing.

**2. Nobody has studied the current process.** Before automating, find out how the support team routes tickets today. Which criteria decide the SLA (service level agreement) or service offering? Does routing choose the support tier or product specialist? What automated rules or workflows exist, and when do they fail? What happens to edge cases and ambiguous tickets, and how are priorities set? More knowledge of how people handle these cases makes it easier to work with Claude on the task.

**3. The categories are too loose.** A ticket saying "Why won't my export finish?" fits both Problem and Question. How effectively Claude routes tickets is directly proportional to how well-defined the system's categories are, so a clear list of user intent categories is crucial.

**4. Intent is the only signal.** Routing and prioritization might also depend on urgency, customer type, SLAs or language. Please state which of these the system will take into account.